A conference organizer is assembling a panel on how AI clients find Model Context Protocol (MCP) servers, and she needs to know who heads the relevant effort and which companies they come from.

The MCP Server Card Working Group has two Leads. David Soria Parra is from Anthropic and uses the GitHub handle @dsp-ant. Sam Morrow Drums is from GitHub and uses @SamMorrowDrums. Each serves a 6-month term that ends Aug 14, 2026, which matters if her event falls after that date. The group's membership also includes Tadas Antanavicius (@tadasant) at the level of WG Member, with no organization listed. She can approach the two Leads about the group's direction and list Tadas as a member rather than a Lead.